Ingrid, a DevOps engineer, has been told that her JavaScript job should call Claude on Google Vertex AI while acting as a designated service account. She knows the account's email address and needs to build the credential.

With the Anthropic SDK for Google Vertex (`@anthropic-ai/vertex-sdk`), this is impersonation. She builds the credential from `GoogleAuth` and `Impersonated` in `google-auth-library`, then hands it to the `authClient` option of `AnthropicVertex`:

```js
import { AnthropicVertex } from '@anthropic-ai/vertex-sdk';
import { GoogleAuth, Impersonated } from 'google-auth-library';

const authClient = new Impersonated({
  sourceClient: await new GoogleAuth().getClient(),
  targetPrincipal: 'impersonated-account@projectID.iam.gserviceaccount.com',
  lifetime: 30,
  delegates: [],
  targetScopes: ['https://www.googleapis.com/auth/cloud-platform'],
});

const client = new AnthropicVertex({
  authClient,
  region: 'global',
  projectId: 'my-project-id',
});
```

The `sourceClient` value comes from awaiting `new GoogleAuth().getClient()`. Ingrid replaces the placeholder address in `targetPrincipal` with the email of the account to be impersonated, and `'my-project-id'` with her project ID.